Delight.ai chooses a model for each task with an internal test set. The set is built from real examples of the behaviors the team cares about: hallucinations, out-of-scope handling, and intent classification edge cases. Whichever model performs best on a given task is the one the company uses. Clara Park, a software engineer on Sendbird's AI/ML team, said the tradeoffs shift by task. Summary generation needs to be fast, whereas hallucination detection can afford to be slower because accuracy matters more there.